**Q: Which cues tell `k12-lesson-plan-creation` what subject a lesson belongs to?**

Anthropic's `k12-lesson-plan-creation` skill lists cues for each of its four subjects, mixing topics, standards and curriculum names.

- **Math:** CCSS-M standard codes and IM (Illustrative Mathematics), plus topics such as fractions, geometry and algebra.
- **ELA:** CCSS-ELA codes (RL/RI/RF/W/L), plus reading, writing, phonics and vocabulary.
- **Science:** phenomena, NGSS Performance Expectations and the OpenSciEd curriculum, plus biology, chemistry, physics and earth science.
- **Social studies:** the C3 inquiry arc and state social-studies standards, plus history, civics, geography and economics.

A teacher who mentions OpenSciEd is therefore routed to science, and one who cites an RL code is routed to ELA.